**Q: I'm new to the Zoom web SDK. Is `ZoomMtg.getAttendeesList` the call for everyone in the meeting?**

Close, but the capitalization is off. In the Zoom Meeting SDK Web Client View the method is `ZoomMtg.getAttendeeslist({})`, with a lowercase "l" in "list". The Client View skill of the Zoom plugin for Claude shows three other calls for reading meeting information, each with a `success` callback. `getCurrentUser` returns the current user at `res.result.currentUser`, `getCurrentMeetingInfo` returns the meeting info, and `getWebSDKVersion` returns the SDK version.

```javascript
ZoomMtg.getAttendeeslist({});

ZoomMtg.getCurrentUser({
  success: (res) => console.log(res.result.currentUser)
});

ZoomMtg.getCurrentMeetingInfo({
  success: (res) => console.log(res)
});

ZoomMtg.getWebSDKVersion({
  success: (version) => console.log(version)
});
```